`global`, the first segment of the Amazon Bedrock ID `global.anthropic.claude-opus-5-6`, gives AWS permission to route Claude Opus 5.6 requests worldwide. Restricting requests to a single geography requires that geography's prefix in its place. Claude Opus 5.6 might not take the prefix an application uses today, so check which prefixes the model takes ahead of the switch.